With Claude Haiku 5.5, on-demand compaction is available in beta on both Microsoft Foundry offerings and both Google Cloud offerings. These are Microsoft Foundry (hosted on Azure), Microsoft Foundry (hosted on Anthropic), Claude Models on Google Cloud (Anthropic managed) and Claude Models on Google Cloud (Google managed). Access is through the Messages API: the application sends the conversation with the `compaction` parameter and the `compact-2026-09-04` beta header, and Claude answers with a summary in place of a reply.